**Q: 421 vs 403 from the HTTP Managed Agents TypeScript MCP server: what's the difference?**

Each status comes from a different header check in `src/server-http.ts` of the anthropics/claude-quickstarts server (`managed-agents/mcp-server-typescript`).

HTTP 421 means the request's `Host` header isn't in `ALLOWED_HOSTS`. Add the tunnel or deploy hostname to that setting, and include the port if the client sends one.

HTTP 403 means the request carried an `Origin` header that isn't in `ALLOWED_ORIGINS`. Server-to-server MCP clients send no `Origin`, so a 403 indicates that a browser is calling, not an MCP client. Together the two checks close DNS rebinding against a server running on your laptop.